An admin at a document-search company opens the Verification Portal to accept the **Platform Zero Data Retention terms**, a step toward offering zero data retention (ZDR) to clients on Claude Platform. The portal offers to link the organization to another one. He also recalls that the company agreed to ZDR terms some time ago.

Each is a reason to stop and ask the Anthropic account team before continuing:

- **Earlier acceptance.** A company that accepted ZDR terms before might not need these terms. The same holds for a company that has only non-promptable offerings.
- **A link offer.** A link can't be undone by the company itself. It also has consequences, because accepting in one linked organization can turn on ZDR in the others.

He leaves both the link and the terms untouched until the account team replies.